**Q: Containers lose their state when they stop, so I figure stopping the claude-cookbooks research agent wipes my conversation and I start over. True?**

Not in hybrid mode, the Tier 1 Local Docker path that runs the Claude Agent SDK research agent as a server. That setup mounts the host folder `./sessions` at `/data` in the container, so the contents of `/data` are kept on your machine.

You can test it: send a message to a session such as `demo-1`, stop the container, then start it again from `claude_agent_sdk/hosting/docker/`:

```bash
docker compose up
```

Send another follow-up to the same session. The agent still has the context of the conversation, because `./sessions` persisted `/data` while the container was down.